**Geometry paths A, C1 and none in rfq-to-quote**

Claude for Manufacturing's rfq-to-quote skill defines three geometry paths for lines that are not modeled from a drawing:

- `A`, text only: the model is built from the text with the same calls as the drawing path C2, and every dimension is marked `from_text`. It supports a ROM (rough order of magnitude) only, never a firm quote.
- `C1`, STEP file with no drawing: the STEP is imported and read, with nothing generated. STEP import through the connector is unverified.
- `none`, repeat part: nothing is built. The line is priced from its routing or actuals after Gate 3, or a question goes back.